Breakpoint slots limit how many cache points one Claude Messages API request can hold, and there are 4. Explicit cache breakpoints, meaning `cache_control` on individual content blocks, each take one. Automatic caching, the top-level `cache_control` field, can be used in the same request, and its breakpoint takes a slot as well. When 4 explicit block-level breakpoints are already present, none remains for the automatic one, and the API responds with a 400 error.